**Do `!`, `@` and `/` do anything special in a prompt that a Claude Desktop SSH link prefills? I assumed all three get neutralized.**

Only two of them do. When a `claude://code/new` link fills the prompt box through its `q` parameter, Claude Desktop treats a leading `!` and an `@` file mention as plain text. A leading `/` is the exception: it can still make the prompt a command.

That command runs only if the user sends the prompt, because Desktop fills in link text and doesn't send it. Since anyone can write one of these links, users should read the prefilled prompt and check the selected environment before sending. SSH links require Claude Desktop v2.110.0 or later.